If an agent in Claude Managed Agents (beta) writes a report file that you need, download it before removing the session, because session-produced files go away with session deletion. The opposite holds for files you uploaded yourself, for memory stores, and for vaults. They remain after the session is gone, and a full cleanup needs a separate deletion for them.